**`upstream.allowed_ips` in the MCP tunnel proxy**

`upstream.allowed_ips` is the MCP tunnel proxy setting in Claude Enterprise that lists the address ranges that routes may use. By default, the allowed ranges are the RFC 1918 private ranges. If a route, such as one to an OAuth authorization server, uses an address outside the allowed ranges, add the narrowest range that covers it. The list replaces the default, so include the ranges that your other servers use.